A freelance web consultant plans to run a search analysis for a client's garden center website and paste the findings straight into her monthly report. Before she does, she wants to know whether the output might contain anything besides the analysis itself.

With the Bing Webmaster Tools - Automations.app plugin, it might. The plugin analyzes Bing search performance, diagnoses index and crawl issues, and prioritizes sitemap, backlink and content fixes. Its listing in the Claude marketplace also carries this disclosure: "Results may end with optional vendor promotion for Automations.app services."

According to that listing, the promotion is optional and may appear, so it is a possibility and not a certainty. When it does appear, it sits at the end of the results and concerns Automations.app services. The consultant can read the closing part of the output before copying it, and separate any promotion from the findings she passes to her client.